**Quick one: what lifetime does the Claude API's automatic cache breakpoint get, and is it a freebie on top of my explicit markers?**

Five minutes unless you say otherwise, and it isn't a freebie. The TTL (time to live, how long a cache entry lasts) defaults to 5 minutes for the breakpoint that automatic caching places. To get the 1-hour TTL, add `ttl: "1h"` to the request's top-level `cache_control` field:

```json
"cache_control": {"type": "ephemeral", "ttl": "1h"}
```

As for the count, a request has 4 breakpoint slots and the automatic breakpoint occupies one of them, which leaves room for three explicit block-level markers. The 1-hour TTL carries a 2× write price, which pays off when requests sharing the prefix start 5 to 60 minutes apart.